Roughly 80% of the effort on an agent goes to testing, optimization, and continuous improvement after it is first built, leaving only about 20% for the initial build. That split is the Cresta team's figure, shared in Anthropic's October 5, 2026 article on Conductor, the agent that Cresta built on the Claude Agent SDK to build other agents. From it the team concludes that the iteration loop, rather than the launch, should shape a team's tooling, a practice it titles "Getting to production is the easy part."